**Briefing: the Our World in Data plugin for Claude**

Our World in Data is the name of a plugin in the Claude marketplace, listed at claude.com/marketplace/plugins/our-world-in-data. The listing describes it as "Agent skills for working with Our World in Data," which means the plugin shares its name with the publisher whose charts, explorers and articles it works with.

**What it contains.** The plugin includes one item, a skill named `owid`. All of the abilities that the listing advertises for the plugin also appear in the description of that skill.

**What it does.** According to the listing, the plugin covers four kinds of work:

- Search: it looks through the charts, explorers and articles that Our World in Data has published.
- Retrieval: it fetches the data behind those items, along with their metadata.
- Embedding: it embeds charts.
- Citation: it cites the original sources.

These abilities reach two layers of material. One layer is the published work itself, meaning the charts, explorers and articles. The other is what stands behind that work: the data, the metadata and the original sources.

**What it requires.** The listing's summary ends with the words "No API key." A person who wants to use the plugin does not have to obtain or supply a key. The marketplace page offers an "Add to Claude" link, which opens in a new tab.